Lars builds an Express service for an architecture firm's drawing archive. Staff will send floor plans from Claude, and he needs strangers turned away and each plan filed under the person who sent it.

Anthropic's TypeScript sample for file uploads, which use the experimental MCP extension `io.modelcontextprotocol/files`, handles this with `signIn`. It is Express middleware that Lars writes himself and mounts on the MCP route:

```ts
app.use("/mcp", signIn);
```

When a request's token is missing, invalid, expired, or issued for another server, `signIn` responds with a `401` that names the server's discovery metadata. When the token is valid, it sets `req.auth`. Handlers in `@modelcontextprotocol/server` 2.4.0, the version that the sample ran with, then read the value as `ctx.http?.authInfo`. Lars needs the signed-in user later, because `requestState`, the string that links an upload's two calls, is tied to that user's ID.